`apiconnector:read:admin` and `apiconnector:write:admin` belong to the Conference Room Connector (CRC) group of Zoom's classic OAuth scopes, the permissions that give an app its associated APIs. The read scope lists three: List API Connectors, Get an API Connector and Get an API Connector's private key. The write scope lists four: Create an API Connector, Update an API Connector, Delete an API Connector and Update an API Connector's private key. They are documented in `classic-scopes.md` in the Zoom plugin of anthropics/knowledge-work-plugins.